**Q: Syntax for naming specific users, teams and bots in `.claude/approvals.yml`? Exclusions too.**

A Claude Approvals people list accepts these items:

- One login, such as `ana-acme`. Inside a condition, put it in single quotes.
- A team of the repository's GitHub organization, such as `acme/payments`.
- One bot, such as `bot:dependabot`, with no `[bot]` suffix. `bot:claude` means Claude's apps.
- `pr/authors` or `pr/opened_by`, meaning the accounts that the fact holds.

An item with `!` takes accounts away. It must be quoted, with single quotes in a condition, and it must sit beside an item that has no `!`.

```yaml
    if: "ANY pr/authors = [humans, '!acme/interns']"
    verdict:
      claude: comments
      seats: [{ count: 1, from: [acme/payments, "!pr/authors"] }]
```